**Q: Signs of an out-of-memory kill, per the sample OOM runbook in claude-cookbooks?**

The sample runbook `managed_agents/example_data/sre/runbooks/oom.md`, example data for the Claude Managed Agents cookbooks in Anthropic's claude-cookbooks repository, lists three symptoms of an out-of-memory (OOM) kill in Kubernetes:

- The container exits with code 137.
- `OOMKilled` appears in the pod events.
- Heap-exhausted errors show up in the application logs.

Each sign turns up in a different place: the container's exit code, the pod's events, and the application's own logs. The exit code also matters during triage, because the runbook's first step ties exit 137 to the kubelet OOM killer.